# Troubleshooting: The MCP Inspector Altered or Refused Server Content

Several behaviors of the MCP Inspector (v2) look like faults but are deliberate defenses against the server under test.

**Tool names or results contain visible escape codes.**
The CLI, the TUI (terminal interface) and mcpdo (the command-line tool that keeps connections open between commands) print control characters as visible escapes. This applies to names, descriptions, results, resources and error messages, and it stops a server from driving your terminal with escape sequences.

**An MCP App's frame disappeared.**
The frame is held to a policy built from the Content Security Policy (CSP) grants the app was approved for. When it starts to navigate away from the document the host loaded, the Inspector closes the relay, removes the frame and states the reason.

**An app's `tools/call` fails with `-32602`, and the server never saw it.**
The Inspector returns that JSON-RPC error itself in two cases: the server does not list the tool, or the tool's `_meta.ui.visibility` excludes `"app"`. Check the tool list and the visibility value.

**A URL elicitation will not open.**
A URL elicitation is a server's request to open a URL. Only `http` and `https` URLs are opened. Any other scheme is refused, and the reason is displayed.

**A schema pattern is reported as unverified.**
Patterns from a server run through a linear-time matcher with per-pattern and per-schema limits. A pattern beyond those limits gets this label.

**A large payload is not pretty-printed.**
The content viewer caps pretty-printing and shows anything over 256 KiB unformatted.

**A streamed response is only partly recorded in the Network log.**
The log caps the body it records for a streamed response, so a server that never stops streaming cannot exhaust the web backend's memory.